A recipe website has two teams, each working in its own Claude Platform Workspace. The content team submits a bulk job that tags recipes by cuisine, and the search team's service tries to fetch the output from its own Workspace without success.

This is how the Message Batches API, Claude's asynchronous route for Messages requests, is designed. A batch and its results belong to the Workspace that created them. Access is limited to API requests in that same Workspace and to users who hold permission to view Workspace batches in the Console. The retrieval call therefore has to be made in the content team's Workspace.

If someone with viewing permission cannot download results from the Console, a setting may explain it: Console downloads can be turned off for the whole organization or for an individual workspace.